If a host silently promoted a file inside an approved skill to an active skill, a Model Context Protocol (MCP) server could bring in new instructions and permission requests on the strength of an earlier approval. To prevent that, each inner `SKILL.md` needs the user's new and explicit consent before activation, whatever was granted to the skill containing it. Until the inner skill is activated with an approval of its own, any `allowed-tools` value in its frontmatter does nothing. This is the nested skill consent rule of the MCP Skills Extension, SEP-2640, a Final proposal dated 2026-04-23.